How does a brand compare with its competitors in AI-generated answers, which sources do AI engines cite, and how is the brand's presence shifting over time? A user with those three questions can take them to OpenLens, a brand visibility plugin for Claude. Competitor comparison, a view of cited sources, and tracking over time are all claimed on its page in the Claude marketplace.